One container image serves two purposes at a boat-rental platform: it runs the booking assistant that calls Claude, and it is now reused for a maintenance task that rewrites the permitted networks. The developer adds an access token to the task's environment and assumes that it will be the credential sent.

The image already sets `ANTHROPIC_API_KEY`, and that decides the outcome. The SDK and the `ant` CLI read a token from `ANTHROPIC_AUTH_TOKEN` or a key from `ANTHROPIC_API_KEY`, and when both are set they send the key. This matters for the IP allowlist Admin API (beta), because a Claude Console organization replaces its list with an access token. The task's start script needs to clear the key before the Python SDK or the CLI runs:

```bash
unset ANTHROPIC_API_KEY
```

With only `ANTHROPIC_AUTH_TOKEN` left, the call to `client.beta.organization.ip_allowlist.update()` goes out with the token.